**Q: Burned through my Claude Ultra usage by Wednesday. Any way to get it back to full?**

Yes, if you have a limit reset. A Claude Ultra subscriber who has a limit reset can use it to reset their weekly usage limits back to full. The option depends on actually having one, so it isn't something to assume is always on hand. For context, the Ultra plan includes 10 times the Pro plan's usage every week, with a weekly usage limit that applies across all models and a separate weekly limit for Fable. A limit reset acts on your weekly usage limits.